Before a pilot, a plant's operations director asks how thoroughly the steps that copy an existing CAD model and protect the original have been exercised against Fusion.

Claude for Manufacturing answers this in `adapt-prior-model.md`, the file that defines opening a prior model, applying parameters and saving the result as a new document. It states that the open, save-as-new and untouched-check calls have not been run through the connector in the repository, for either caller: `design-space-explore` or `rfq-to-quote` path B.

Two instructions follow for Claude. Where a run depends on those calls, it should say that they have not been run. It should also not report the prior model as untouched without the step 7 read, the read-only check that the model's version number still equals the one recorded at step 1.